Three organizers of a neighborhood food drive keep emailing each other different versions of the same plan, and nobody knows which copy is current. One of them drafted it with Claude and asks whether they can all work on one copy.

They can, through Claude Artifacts. An artifact is something Claude makes for a user, and a team can work on the same doc, deck, design or dashboard together with Claude. The organizer who made the plan shares a link to it, and the others then work on that one document with her and with Claude.

The link is private by default, and only the creator sees an artifact until she shares it. Who can open the link depends on the plan: Free, Pro and Max users can share with anyone who has it.